Zero cache reads and a bill higher than running with caching off: Anthropic recorded that outcome on a 20-issue triage job using Claude Sonnet 5 and the 5-minute prompt cache. An average run came to $4.24 USD, and a later re-run with the same configuration gave $4.28 USD. Only 25 tokens caused it. They formed a changing status line placed at the very start of the system prompt, so no request matched a cached prefix.